A bookkeeper combined an imported project with his same-named project in Claude Desktop on third-party (3P), using **Merge into existing**. The duplicate has disappeared from the app, and he wants to know where the files that the import brought for it ended up.

They stay in the duplicate's folder, which is in `~/Claude/Projects` by default. The folder has the project's name, and if a folder with that name already existed, the import added a number such as `(1)`.

Whether the folder is attached to his existing project depends on the version. In Claude Desktop 20.10192.0 or later, the merge adds it if it holds files. Earlier versions don't add it, so he would add it himself with **Add** next to **Folder** on the existing project's page.